Yuki wrote a lightweight relay for her robotics lab's Claude Code users. To free connections sooner, it closes the response as soon as the last text has gone out. Nothing errors on her side, but colleagues report that Claude Code acts as though the network failed.

Claude Code expects an LLM gateway to relay each streaming response's full event sequence, in order, through the final `message_delta` and `message_stop` events. Yuki's shortcut cuts those last events off. If the body ends cleanly after a content block has started but before the final `message_delta`, Claude Code treats the response as a dropped connection, even though the gateway closed it tidily.

She changes the relay to keep the response open until `message_stop` has been passed along, and she makes sure that it neither reorders nor skips the events before it.